The Claude Code prompt library is a page of copy-paste prompts for Claude Code, tagged by task and role. It serves two situations: exploring ways of working you haven't tried, and getting going when you're not sure where to start. Its prompts are starting points rather than scripts, so replace details such as file names and numbers with your own before sending one. A typical entry, for finding where something happens in a codebase, reads:

```text
where do we validate uploaded file types?
```